**`ZoomVideo.setLogLevel('debug')` in the Video SDK for Web**

`ZoomVideo.setLogLevel('debug')` turns on debug mode in the Video SDK Web example of the Zoom plugin's testing guide, in Anthropic's knowledge-work-plugins repository. It is called after a client from `ZoomVideo.createClient()` has been initialized with `'en-US'`, `'CDN'` and an options object. That object sets `enforceMultipleVideos`, `stayAwake`, `patchJsMedia` and `leaveOnPageUnload`, all to `true`.

```javascript
const client = ZoomVideo.createClient();

await client.init('en-US', 'CDN', {
  enforceMultipleVideos: true,
  stayAwake: true,
  patchJsMedia: true,
  leaveOnPageUnload: true,
});

// Enable debug mode
ZoomVideo.setLogLevel('debug');
```